A board-game publisher archives the rulebook drafts that a Claude agent produces. The first version of the archiver wrote each draft to disk under whatever name the listing reported.

For files from a Claude Managed Agents (beta) session, save under the file ID, because `entry.filename()` was chosen by the agent or the uploader. Note also which Anthropic Java SDK accessor does what: listing goes through `client.beta().files()`, while downloading uses `client.files()`.

```java
var outDir = Files.createDirectories(Path.of("session_files", session.id()));
var page = client.beta().files().list(FileListParams.builder()
    .scopeId(session.id())
    .addBeta("managed-agents-2026-04-01")
    .build());
for (var entry : page.autoPager()) {
    if (!entry.downloadable().orElse(false)) continue;
    try (var download = client.files().download(entry.id())) {
        Files.copy(download.body(), outDir.resolve(entry.id()), StandardCopyOption.REPLACE_EXISTING);
    }
}
```

`download.body()` supplies the content that `Files.copy` writes to `outDir.resolve(entry.id())`, replacing any earlier copy. The filename can still be printed beside the ID for display.